The key an admin hands over sets the ceiling on what Claude can do in a tool, since Claude cannot go beyond its permissions. A read-only key is therefore the right grant for monitoring, go-to-market, data warehouse, and knowledge and docs tools. Write access, alongside read, is recommended for just two categories, issue tracking and code. These are the recommended access levels for Claude Tag connectors.